**Where an element reference works and where only a coordinate does**

An element reference such as `[ref_2]` is not accepted everywhere in Claude's browser use tool (`browser_toolset_20260801`). It is the sole option for `form_input`, `scroll_to` and the off-by-default `file_upload`, whose input shape is `RefTarget`. It is no option at all for `scroll`, `mouse_move`, `left_mouse_down`, `left_mouse_up` and `left_click_drag`, which need a position given as a `CoordinateTarget`. Between these groups sit `hover` and the five click members (left, right, middle, double and triple): they work with a coordinate or a reference, and their shape is called `Target`.